The Claude for Manufacturing onboarding interview has ten groups, run in this order:

1. Systems
2. Documents
3. Export folder and dropped files
4. Time configuration
5. Vocabulary and report depth
6. Sites
7. Capability profile and machining data
8. Standards, clauses and approved suppliers
9. Templates
10. Commercial rates

The sequence places what can be read ahead of what must be asked, which leaves the user with fewer questions to answer.